**Is there a ready-made tool for checking Anthropic's Access Transparency log, or do I write the Merkle proof code myself?**

Anthropic publishes an open-source verifier called `axt-verify`. It checks your organization's transparency log, the signed, append-only record of Access Transparency events that you read through the Compliance API. The log is in beta and is available to eligible Access Transparency customers. The verifier is one Go binary that runs on your own infrastructure. Install it with Go 1.27 or newer:

```bash
go install github.com/anthropics/axt-verify/cmd/axt-verify@latest
```

Writing your own verifier remains an option if you need one. The log follows the C2SP tlog-tiles format, so build on a tlog-tiles library, and pick one that supports ECDSA note keys.